**Who manages connections to private MCP servers, and where**

Organization admins are the people who manage connections to private Model Context Protocol (MCP) servers, and the place they do it is workspace settings in the Claude Console. Support extends to the Messages API as well as Claude Managed Agents. The feature these admins manage is MCP tunnels, which Anthropic released on May 19, 2026 as a research preview available on request.